The hiring-screener skill in Anthropic's Small Business plugin scores each rubric criterion on a four-point scale. A 3 means clear evidence at or above what the role needs. A 2 means evidence of something close or adjacent. A 1 means little evidence, but not contradicted. A 0 means the evidence is absent or points the other way. The skill's reference holds that more granularity would be false precision from a one-page document.